A developer returns to a month-old bulk job and finds nothing to download. Age is the likely explanation, since results stay available for 29 days and no longer. With any batch that acts strangely, cancellation is the other state to rule out. In the Message Batches API the 29 days are counted from the moment of creation, recorded in `created_at`, and the end of processing in `ended_at` has no influence on them.